For generating images, anthropics/claude-cookbooks pairs Claude with Stable Diffusion in the notebook `misc/illustrated_responses.ipynb`. For reading images, the `multimodal` folder has four vision notebooks: `getting_started_with_vision.ipynb` for first steps, `best_practices_for_vision.ipynb` for best practices, `reading_charts_graphs_powerpoints.ipynb` for interpreting charts and graphs, and `how_to_transcribe_text.ipynb` for extracting content from forms. All five appear in the Claude Cookbooks README under Multimodal Capabilities.